**Q: I don't have Zoom tokens yet. Is the Zoom Plugin for Claude of any use before I hook up its MCP servers?**

It is, because the partner-built Zoom Plugin in Anthropic's `knowledge-work-plugins` repository has a standalone mode that needs no connectors, the bundled MCP servers that give live tool access. Without them, the plugin can still:

- choose the right Zoom surface for a new integration;
- plan SDK, REST API, webhook, OAuth, and MCP implementations;
- compare Meeting SDK vs Video SDK vs Zoom Apps vs REST API;
- debug architecture, auth, event-delivery, and integration mistakes;
- use the Zoom reference library bundled in `skills/`.

Live tool execution against Zoom-hosted MCP servers is what requires the connectors.